Two inputs turn a planned Claude API timing experiment into a dollar figure. One is the number of tokens involved, found in the logs the application keeps or worked out from its code. The other is the live Claude API pricing page, fetched before any dollar amount is quoted. Applying those prices to those counts gives the test's expected spend, and it is fine for the first version of that number to carry the word "estimated".